Activity Feed records, part of the Compliance API, include changes to an organization's IP allowlist (beta), so those changes can be audited. The condition is that the organization has set up the Compliance API. The records are useful when the checkbox that lets admins (Claude Console) or owners (claude.ai) reach the settings page from any IP address is selected, because a compromised admin or owner session could then be used to edit the list remotely.